`required` is a mark that a plugin can carry in a `marketplace.json` on an organization's gateway or configuration server. In Claude Desktop v19.9903.0 (2026-12-10), for third-party (3P) deployments, the app began reinstalling such plugins at each sync, and people could not remove them. Marking a plugin `auto_install` is the way to let people remove it.